A regional manager who oversees several apartment buildings already uses Claude for much of her day. Her portfolio lives in AppFolio, and she wonders whether she can act on it from the same conversation instead of switching tools.

AppFolio Realm-X is a connector listed in the Claude marketplace for this purpose. Its listing carries the tagline "Operate your portfolio directly from Claude" and invites AppFolio users to "Use Claude to get real work done in AppFolio." The listing presents the connector as a way to extend the AppFolio experience to Claude, so that users get work done wherever they work best.

To start, the manager opens the AppFolio Realm-X page in the Claude marketplace and selects "Add to Claude," which opens in a new tab. According to the listing, her AppFolio user permissions securely govern all activity through the connector.